totalVI, the scvi-tools model for CITE-seq data, needs raw counts. The totalVI reference in the scvi-tools skill of Anthropic's Bio-Research plugin stores RNA counts in a layer and requires that protein data be raw ADT (antibody-derived tag) counts, not CLR-normalized values.

```python
adata.layers["counts"] = adata.X.copy()
```

It also warns about imports from Seurat. Seurat's `NormalizeData(normalization.method = "CLR")` transforms the counts, so the original assay must be used.